An authentication code copied into a Slack post or a saved document lasts beyond the conversation and is seen by people who took no part in it, which makes that leak worse than a code shown in chat, though the chat case is also bad. For this reason, outward writes face the strictest reading of the ban on reproducing such codes, according to the Gmail inbox traps guide in Anthropic's Small Business plugin.